**Why content is withheld after context compaction**

After context compaction or another mid-session history rewrite, a Claude Enterprise local session transcript normally proceeds with whatever the client sent as new history. With finite retention and assistant messages in that new history, less is visible. Everything in it through the final assistant message is held back, leaving the later user messages and then the remainder of the session. The Compliance API signals both events: one record at the rewrite point and another noting the withholding. These endpoint-generated records have the provenance type `synthetic_marker`.